**Q: I know how to delete a Claude chat by clicking its title, but I expected a multi-delete option in there too and don't see one. Where does bulk deletion live?**

Bulk deletion in the Claude app is done from Recents, the list of your conversations, rather than from an open conversation's name. To reach Recents, hover over the left side of the window and select "View all".

Clicking a conversation's name at the top of the screen gives you "Delete" and "Rename" for that individual conversation. Once you are in Recents, you can check the selection boxes of several conversations, which appear on hover, and remove them together with the "Delete Selected" button.